Sometimes the evaluated Claude app returns its markup or data inside the response text instead of writing a file. In the claude-api skill's hill-climbing workflow, which improves an app through repeated eval rounds, this case needs no additional work from the eval runner when the full report viewer is used. If an assistant turn's `content` holds a fenced block whose language is `html`, `svg` or `json`, and the turn carries no `attachments`, the viewer lets the reviewer display the block. The control it adds on its own is labelled "> Render".